Host or participant is encoded as an integer, 1 or 0, in a field called `role`, and the meeting number travels as digits only in a field called `mn`. Alongside them sit `sdkKey`, taken from the `ZOOM_SDK_KEY` environment variable, and `iat`, `exp` and `tokenExp`. Together these six fields form the Zoom Meeting SDK signature payload in the REST API + Meeting SDK example (Pattern 3) of the partner-built Zoom plugin from anthropics/knowledge-work-plugins.

```javascript
mn: String(meetingNumber).replace(/\D/g, ''),
role: parseInt(role, 10), // 0 = participant, 1 = host
```